**Troubleshooting: a workspace's rate limit response looks incomplete**

*Symptom.* You call `/v1/organizations/workspaces/{workspace_id}/rate_limits` in Claude Platform's Rate Limits API, and some groups or limiters are missing. A group is a set of shared limits, and a limiter is one measure inside it, such as `requests_per_minute`.

*Cause.* This endpoint reports overrides, the values stored on that one workspace. Unless you ask for more, it leaves out whatever comes from the organization.

*A whole group is missing from `data`.* The workspace has overridden nothing in that group. That does not make it unlimited: the organization's limits for the group apply.

*A group is present, but one limiter is missing from `limits[]`.* That limiter has no override, and the organization's value applies. If a group shows only `requests_per_minute` and `input_tokens_per_minute`, its `output_tokens_per_minute` is inherited.

*`org_limit` is `null`.* Each listed limiter has `type`, `value`, `org_limit` and `source`. The `org_limit` field holds the organization's figure for the same limiter. A `null` means that the organization has configured no limit of that type. In this default mode `source` always reads `{"type": "workspace"}`.

*Fix.* Add `include_inherited=true` to see inherited values alongside the overrides. With the Python SDK and an Admin API key in `ANTHROPIC_API_KEY`:

```python
import anthropic

client = anthropic.Anthropic()

rate_limits = client.organization.workspaces.rate_limits.list(
    "wrkspc_01JwQvzr7rXLA5AGx3HKfFUJ",
    include_inherited=True,
)
for entry in rate_limits:
    for limit in entry.limits:
        print(limit.type, limit.value, limit.source.type)
```

*Related symptom: the default workspace's ID cannot be found.* The List Workspaces endpoint omits the default workspace unless the request passes `include_default=true`. Workspace IDs can also be looked up under Workspaces in the Claude Console.